**Troubleshooting: an MCP client and server disagree about an extension**

**Symptom.** A Model Context Protocol (MCP) client supports an extension, an optional capability layered on the core protocol, but its features fail against a particular server. The steps follow SEP-2133, the extensions proposal created 2025-01-21. It is Final and preserved as accepted, so confirm details against the current specification.

**Step 1: read the `initialize` response.** A server declares extension support there, inside `result.capabilities`. A server that offers tools and supports the UI extension returns this `result`:

```json
{
  "protocolVersion": "2025-06-18",
  "capabilities": {
    "tools": {},
    "extensions": {
      "io.modelcontextprotocol/ui": {}
    }
  },
  "serverInfo": { "name": "ExampleServer", "version": "1.0.0" }
}
```

**Step 2: interpret the map correctly.** The `extensions` field maps extension identifiers to settings objects. An empty value such as `{}` is easy to misread as a refusal, but it only says that there are no settings. Look for the identifier itself among the keys.

**Step 3: check the shape of any settings.** No single schema covers all settings objects, because each extension specifies its own. Compare a non-empty value with the definition given by that extension.

**Step 4: if the server does not support the extension, fix the client.** Responsibility falls on whichever party has the support, and in this case that is the client. It MUST do one of two things: revert to core protocol behavior, or reject the request with an appropriate error when the extension is mandatory. The same rule binds a server whose client lacks support. Extensions SHOULD document the fallback they expect, so look there before designing your own.